**An API swap that arrives with an automatic GKE upgrade**

Even when nobody touches a self-hosted Claude Managed Agents install, the API under its sandboxes can change, because Google Kubernetes Engine (GKE) upgrades clusters automatically. Those upgrades take out the Agent Sandbox add-on's `v1alpha1` API and put `v1beta1` in its place. You are affected if the old version remains in either of two places. One is the cluster, in the stored versions of its custom resource definitions. The other is any install of the sandbox chart. Finding `v1alpha1` in just one of them calls for a sandbox migration to `v1beta1`.